**Q: Claude is helping me set up a Claude Code cloud environment and just asked for an API key. Do I paste it in the chat?**

Don't put the key in a message. When Claude needs a key during setup, it shows a form, and you enter the key in that form at claude.ai/code.

The form saves the key as a network secret. That is an API key or token stored on the cloud environment, outside the session's VM, which Anthropic's agent proxy adds to requests for the hosts listed on it after each request leaves the VM. Network secrets exist only in Anthropic-hosted environments. A session can still read the key if the API repeats it in a response, so give Claude a narrowly scoped one.